**My manager only wants "the winner and how many seconds it saves" from our Claude API latency search. Is that the normal deliverable?**

The hand-over from a measured latency search is wider than one line. It puts both results (the fastest eligible at no more than today's cost per task, and the fastest within the cost limit), the configurations tied with them, and the baseline next to each other. For every one of them it gives:

- seconds at the percentile you chose
- the second wait, if the workload has one
- quality
- cost per task
- the number of full passes over the eval

One result is recommended, and the user makes the decision from that comparison.